**`max_tokens` in tool loops and with server tools**

`max_tokens` counts thinking and text against one shared allowance, and Claude stops writing when it is reached. In a tool loop on the Claude API, the allowance belongs to each request separately, not to the loop. Server tools add an exception in the reported numbers: one request that uses them can call the model more than once, which lets `usage.output_tokens` come out above the `max_tokens` value that was sent.